`client.messages.create` in the Claude TypeScript SDK is wrapped in `try`/`catch` to handle failures. The `catch` block tests the error against `BadRequestError`, `AuthenticationError` and `RateLimitError`, then falls back to `APIError`, whose branch prints the `status` and message. Here `{...}` stands for the request parameters.

```typescript
try {
  const response = await client.messages.create({...});
} catch (error) {
  if (error instanceof Anthropic.BadRequestError) {
    console.error("Bad request:", error.message);
  } else if (error instanceof Anthropic.AuthenticationError) {
    console.error("Invalid API key");
  } else if (error instanceof Anthropic.RateLimitError) {
    console.error("Rate limited - retry later");
  } else if (error instanceof Anthropic.APIError) {
    console.error(`API error ${error.status}:`, error.message);
  }
}
```